A chart image and a long written report can both be sent as input to the same model, provided the request fits within a context window of 1M tokens. The answer comes back as text, never as an image, and on the synchronous Messages API it can run to at most 128K tokens. These input types, output type, and limits describe Claude Fable 5.2.